A new hire at a car-rental company inherits a TypeScript service that has Claude draft replies to damage claims. He keeps leaving his editor to look up what each field in the request means, and he has started a personal cheat sheet to avoid the trips.

The Anthropic TypeScript SDK (`@anthropic-ai/sdk`) already carries that information in the code. Each method, request parameter and response field is documented in docstrings, and most modern editors display them on hover. Pointing at `client.messages.create`, at a parameter such as `max_tokens`, or at a response field such as `usage` brings up its description.

The library also includes TypeScript definitions for all request parameters and response fields. He can annotate a request object as `Anthropic.MessageCreateParams` and a result as `Anthropic.Message`, and rely on those definitions instead of his cheat sheet.